**`CLAUDE_CONFIG_DIR=/data` in the Agent SDK hosting cookbook**

`CLAUDE_CONFIG_DIR=/data` names the directory where `server.py`, the agent server in the Claude Agent SDK hosting cookbook, persists its state. Two things are written there: the session transcripts and the server's caller-ID → SDK-ID map. In the Kubernetes tier, where each session gets its own pod, `/data` is the pod's ephemeral filesystem, so what `server.py` stores there lasts only as long as the pod does.